**Right domain, wrong ID, and a certificate that came from setup**

An administrator notices that a Claude Enterprise MCP tunnel install has the correct domain but the wrong ID, and that the setup component issued its server certificate. The procedure matches a domain fix: delete the domain that setup stored, then rerun setup. No valid setup token is required for the rerun unless one was obtained for the correct tunnel. Editing `tunnel.id` on Helm, or `TUNNEL_ID` on the first Docker Compose host, is therefore necessary but insufficient. For research preview tunnels, this holds on release 3.0.0 or later.